# Worked example: replacing one workspace with another on a telemetry destination's list

Suppose an administrator uses the Claude API's beta organization endpoints and wants a telemetry destination's workspace list to hold a new workspace in place of an old one. The job takes a read, two changes and a second read. In every path below, `{destination_id}` stands for the identifier of the telemetry destination and `{workspace_id}` stands for the identifier of a workspace.

**Step 1. See what is on the list.** List Telemetry Destination Workspaces shows the workspaces currently on the destination's list, starting with the newest entry.

```
GET /v1/organizations/telemetry_destinations/{destination_id}/workspaces
```

**Step 2. Put the new workspace on the list.** The administrator calls Add a Telemetry Destination Workspace, with the new workspace's identifier as the last segment of the path. The call adds that one workspace.

```
POST /v1/organizations/telemetry_destinations/{destination_id}/workspaces/{workspace_id}
```

**Step 3. Take the old workspace off.** Remove a Telemetry Destination Workspace removes one workspace from the destination's list. This time the last segment holds the old workspace's identifier, and the method is DELETE.

```
DELETE /v1/organizations/telemetry_destinations/{destination_id}/workspaces/{workspace_id}
```

**Step 4. Check the result.** Repeating the GET request from step 1 shows the list after both changes. Because entries come newest first, the administrator looks toward the start of the list for the workspace added in step 2, and confirms that the old workspace no longer appears.

Had the administrator wanted to swap two workspaces for two others, steps 2 and 3 would each have been run twice, since both operations act on a single workspace per call.